Lucía, a freelance web designer, changes whether her phone should alert her about her coding sessions. Right after she adjusts the push notification setting, Claude Code shows a message containing `may not be saved to your account`. She cannot tell whether the change took effect.

The wording expresses uncertainty: the change might have been saved, or it might not. The place to find out is the Claude mobile app. Lucía opens the app on her phone and looks at the same setting there. If it shows the value she chose, the change was saved to her account. If it still shows the old value, it was not. This check applies when Claude Code displays `may not be saved to your account` after a change to a push notification setting.